Reviewing a colleague's Zoom bot, a tech lead finds capture logic scattered across callbacks and failures that all look the same in the logs. She wants one clear place where capture begins and ends.

The Meeting SDK Bot (Linux) guide in the partner-built Zoom plugin (anthropics/knowledge-work-plugins) says to manage the recording lifecycle explicitly. The bot should treat raw recording as a capability switch plus media subscriptions. The guide's sample `RecordingSession` class wraps this in `start()` and `stop()` methods, and `start()` throws a different `std::runtime_error` for each step that can fail:

```cpp
auto* recordCtrl = meetingService->GetMeetingRecordingController();
if (!recordCtrl) {
    throw std::runtime_error("recording_controller_unavailable");
}

SDKError canRecord = recordCtrl->CanStartRawRecording();
if (canRecord != SDKERR_SUCCESS) {
    throw std::runtime_error("raw_recording_not_permitted");
}

SDKError err = recordCtrl->StartRawRecording();
if (err != SDKERR_SUCCESS) {
    throw std::runtime_error("start_raw_recording_failed");
}
```

The messages separate a missing controller, a failed permission check and a failed start. The audio and video subscriptions follow only after all three steps pass.